The Legal Builder Hub `customize` skill, in Anthropic's claude-for-legal repository, carries a guardrail telling Claude never to delete a profile section. If a user asks to remove a watched registry (a GitHub repository or URL the hub pulls community skills from), the skill has Claude offer to mark it `[Paused]` instead and explain that pausing keeps the install history but stops update checks.